**Q: Why does the employment-legal termination-review skill stop non-lawyers?**

Because of the legal claims that can follow a firing. The termination-review skill in Anthropic's claude-for-legal repository has a gate that applies when the user's configured Role is Non-lawyer, and its message to that user gives the reason: "Terminating an employee has legal consequences — wrongful-termination, discrimination, retaliation, and wage-law claims all trace back to how this decision is structured." On the skill's account, all four kinds of claim have their root in the structure of the termination decision. The message therefore goes on to ask whether an attorney has reviewed the termination, and the skill holds back a "Clear to proceed" result until the user gives an explicit yes.